Priya, a backend developer, is refactoring a billing service with Claude Code in her terminal when a notice interrupts the turn, although the answer still arrives afterward:

```text
Streaming response ended before any complete data was received. Retrying without streaming. If this keeps happening, check any proxy or gateway between Claude Code and your model provider.
```

Claude Code shows this warning when a streaming response from the model provider completes without delivering any usable data. It recovers by re-sending the request without streaming, which is why her turn finished anyway.

Priya shouldn't read the absence of further notices as proof that the problem is gone. The warning appears only once per session, and only in interactive sessions. A teammate on an older build would not have seen it at all, because before v2.1.239 Claude Code retried without streaming silently.